**Q: My understanding is that when the Small Business plugin's hiring skill finds gaps in my job description, I get a brief question that I can turn down easily. Is that accurate?**

That is accurate. The job-post-builder skill in Anthropic's Small Business plugin says its merge question, the one Claude asks when your existing document lacks parts found in the skill's reference file, should be short, specific about what is missing, and easy to decline. The skill's sample questions share a pattern. Each notes what your document already has, then names the missing parts, then offers a choice between adding them and keeping your format. The job post sample ends: "Want me to add those, or keep it to your current format?"